**Q: Before I install Claude's `ant` CLI through Go, is there any shell setup I should plan for?**

Possibly one line. The `go install` route, which needs Go 1.26.11 or later, builds the CLI from source:

```bash
go install github.com/anthropics/anthropic-cli/v2/cmd/ant@latest
```

It places the `ant` binary in `$(go env GOPATH)/bin`. Your shell finds commands by searching the directories in `PATH`, so check whether that directory is listed. If it is already there, you have nothing to change. If it isn't, add it:

```bash
export PATH="$PATH:$(go env GOPATH)/bin"
```

With the directory on `PATH`, you can run `ant auth login` to sign in to the Claude API from your computer.